**New to this. When Terraform tells me where Claude Tag's on/off switch or its environment was set for a Slack workspace, what levels can it point to?**

There are six. In the `anthropic_beta_claude_tag_slack_workspaces` data source of the Anthropic Terraform provider, `items.sources.enabled` names the settings level behind `enabled` (whether Claude is on). Likewise, `items.sources.environment_id` names the level behind `environment_id` (the environment Claude's sessions run in, or a self-hosted runner pool). Both have the same six read-only nested attributes: `default`, `slack_channel`, `slack_default`, `slack_grid_channel`, `slack_parent_channel` and `slack_workspace`.

For both settings, the nearest settings level that sets the value decides it.